Adding a Slack token worked on the first try for the developer of a bike-share maintenance app. Replacing it went wrong: he copied the working line, renamed the method, and left the store's ID as the first argument.

In Claude Managed Agents, a vault holds credentials for MCP servers, and the Anthropic Java SDK's two credential calls (both under `client.beta()`) position their IDs differently. `create` leads with the vault ID. `update` leads with the credential ID, and the vault ID moves into the builder through `.vaultId(...)` on `CredentialUpdateParams`.

```java
var credential = client.beta().vaults().credentials().create(vault.id(), createParams);

client.beta().vaults().credentials().update(credential.id(),
    CredentialUpdateParams.builder()
        .vaultId(vault.id())
        .auth(BetaManagedAgentsMcpOAuthUpdateParams.builder()
            .accessToken("xoxp-new-...")
            .build())
        .build());
```

Here `createParams` is a built `CredentialCreateParams`. Because the update uses both IDs, the maintenance app keeps `credential.id()` and `vault.id()` together for each mechanic.